# Worked example: adding October 2026 keys to a Claude Desktop deployment

An administrator wants to choose a release channel, turn off Developer Mode and set a default Quick Entry shortcut. Each Claude Desktop managed key has an MDM name for plist or registry deployment and a JSON shape for local-file or bootstrap remote configuration.

| MDM key | Type | Description | First shipped |
| - | - | - | - |
| `developerModeEnabled` | boolean | Allow Developer Mode | v2.37337.1 (2026-10-13) |
| `releaseChannel` | enum | Release channel | v3.1623.0 (2026-10-20) |
| `quickEntryDefaultShortcut` | string | Default Quick Entry shortcut | v3.1623.0 (2026-10-20) |

In JSON, `releaseChannel` sits under `autoUpdate` and takes `stable` or `staggered`. The other two keys sit under `workspace`. Replace the placeholder with the shortcut string:

```json
{
  "autoUpdate": {
    "releaseChannel": "staggered"
  },
  "workspace": {
    "developerModeEnabled": false,
    "quickEntryDefaultShortcut": "<string>"
  }
}
```

**If bootstrap delivers the settings,** check the trust key. v2.37337.1 made `trustBootstrapLocalExec` unrecognized, with `trustBootstrapDelivery` as its replacement. Until the new key was set, a `bootstrapUrl` from device management was trusted without asking each user, which on Windows meant machine policy only. Every other `bootstrapUrl` asked each user.

**If a device-management profile delivers them,** consider the first application. In v3.1623.0, `relaunchEnforcementHours` gave no waiting period when three conditions held together: the profile set more than the app-behavior keys, it first applied to an app that had started without a profile, and the app would run on that profile after restarting. Someone pushing a first profile to machines where Claude Desktop is already open should plan without that waiting period.